The realism check in Claude Platform's eval health checklist, covering realistic distribution and interaction shape, ends with a disclosure step. After the eval's cases have been compared with production traffic, and its single-turn, multi-turn or agentic form compared with real use, any obvious divergence is named up front. The purpose is calibration: people reading the results can then judge how far the scores transfer to production.